A platform team supports three business units: one calls the Claude API directly, one uses Claude Platform on AWS, and one uses Google Cloud (Anthropic managed). A developer has started writing three separate payload builders for bulk jobs.

One builder is enough for creating a Message Batch, which submits many Messages API requests at once. The body is a `requests` array, and each entry has a `custom_id` and a `params` object of Messages API parameters:

```json
{"requests": [{"custom_id": "my-custom-id-1",
  "params": {"model": "claude-opus-5-5", "max_tokens": 1024,
    "messages": [{"role": "user", "content": "Hello, world"}]}}]}
```

The curl examples for all three platforms send this same body and the header `anthropic-version: 2026-10-21`. The URL and authentication differ: an API key as Bearer token on the Claude API, SigV4 signing plus an `anthropic-workspace-id` header on AWS, and a Google access token on Google Cloud.